**Two rules govern every domain entry update in Claude Tag**

Claude Tag controls Claude's network reach with domain entries, which live in a Bundle and either allow or block requests to hosts. Each entry has a `match` object describing the requests it covers, with fields such as `hosts`, `ports`, and `methods`. The Claude Tag API, a beta for Claude Enterprise organizations only, offers an update operation for the case where an entry should cover different requests than it does now.

The first rule concerns what you omit: any field absent from the update retains its stored value. The second concerns what you include: a list in the update takes the place of the stored list, with no merging. Taken together, the rules mean that you choose which fields to touch, and you state each touched list in full.

In the Python SDK, the entry's `apr_` ID is the first positional argument, the Bundle's `capp_` ID goes in the `bundle_id` keyword, and `match` carries the changes:

```python
client = anthropic.Anthropic()

domain = client.beta.organization.claude_tag.bundles.domains.update(
    "apr_01Tk7mWb4XcQ9dF2yLs8Vn3e",
    bundle_id="capp_011CZkZjLP1cWxj5EtMmdgbq",
    match={"methods": ["GET", "HEAD", "OPTIONS", "POST"]},
)
```

Applied to an allow entry that had `GET`, `HEAD`, and `OPTIONS`, this call leaves the hosts alone under the first rule. It repeats the three original methods next to `POST` because of the second. The entry is still identified by the same `apr_` ID afterward.

Reversing an entry's action is a bigger change. Converting allow to block, or block to allow, requires more fields than an update like the one above.